# Which test command to run in anthropic-sdk-python

The test suite of the Anthropic SDK for Python (anthropics/anthropic-sdk-python on GitHub) runs through `./scripts/test`. Some tests keep snapshots, of two kinds: inline snapshots handled by the `inline-snapshot` tool, and captured snapshots of the HTTP requests that the tests make. The right options depend on what needs updating.

**You only want to run the tests.** Most tests depend on a mock server set up against the OpenAPI spec, for which CONTRIBUTING.md links to steady at github.com/dgellow/steady. Launch it with the first command and test with the second:

```sh
$ ./scripts/mock
```

```sh
$ ./scripts/test
```

**The endpoint is unchanged, but your code handles its response differently.** Here the assertions need updating while the recorded HTTP snapshots can stay as they are. Fix the inline snapshots alone:

```bash
./scripts/test --inline-snapshot=fix -n0
```

**The HTTP request snapshots need refreshing.** Add the `--http-record` flag to the same command:

```bash
./scripts/test --inline-snapshot=fix --http-record -n0
```

**You are tempted to drop `-n0`.** Keep it whenever the `--inline-snapshot` option is present. The `inline-snapshot` tool is incompatible with pytest-xdist, so parallel execution has to be disabled, and `-n0` is the option that does so. That is why it appears in both snapshot commands above.